**Matching the entry name to the manifest name**

The entry name, meaning a plugin's `name` in a Claude Code `marketplace.json`, should be the same as the manifest name, which is the `name` in that plugin's `plugin.json`. Installation goes by the entry name. If the two differ and a user tries to install with the manifest name, Claude Code reports:

```text
Plugin "<manifest-name>" not found in marketplace "<marketplace>"
```